**Where cached copies of transparency log responses may live**

Suppose several verification jobs read the same Access Transparency transparency log (beta) through the Compliance API, and someone proposes one common cache between the jobs and `api.anthropic.com`. That design should be rejected, because a response from this log may be cached by its own requester and by nobody else. Two headers on the `/v1/compliance/transparency_log/` endpoints express the rule: `Cache-Control`, whose value never lacks `private`, and `Vary: x-api-key`, which names the header that holds the Compliance Access Key.